**Pinning the `fable` alias in Claude Code**

The `fable` alias in Claude Code resolves to a model ID, and you can decide which ID that is. On third-party providers, that same ID is the one Claude Code treats as a Fable model for automatic model fallback. A single environment variable controls both behaviors: `ANTHROPIC_DEFAULT_FABLE_MODEL`. In a `settings.json` file, with a placeholder for the ID, it looks like this:

```json
{
  "env": {
    "ANTHROPIC_DEFAULT_FABLE_MODEL": "<model-id>"
  }
}
```